Hannah maintains her team's automation scripts around Claude Code. One of them reacts to the tool servers that Claude uses, and she wants it to tell the servers supplied by the desktop app apart from the ones her colleagues added.

Her script is a hook, and hooks receive details about MCP servers. Claude Code 2.1.337 added `built_in` to those MCP server details. Claude Desktop sets `built_in` on its own servers, so Hannah's hook can read that value from the details it receives and recognize a server that belongs to Claude Desktop.

The distinction matters because some of Claude Desktop's own servers run commands or control the computer. That holds for some of them, not all, so `built_in` identifies whose server it is and not what each one does.